**My messages pile up fast. What exactly does the Enterprise Search digest pull out of my chat tool and my inbox?**

For chat, the digest skill in Anthropic's Enterprise Search plugin gives Claude four jobs. It searches for messages mentioning you with `to:me`, checks the channels you are in for recent activity, looks for threads you participated in, and identifies new messages in key channels.

Email gets three jobs. Claude is to search recent inbox messages, identify threads that have new replies, and flag emails containing action items or questions directed at you. The skill refers to these two tool categories by the placeholders ~~chat and ~~email, and it first has Claude check which sources are connected.